**When `<` becomes `&lt;` in a tool result, and when it doesn't**

An outside email or ticket should reach Claude with `&lt;` in place of each `<` and `&gt;` in place of each `>`. A code file that Claude is editing should arrive unchanged, because Claude needs its exact characters. This Python function covers both cases:

```python
def prepare(text, must_be_exact):
    if must_be_exact:
        return text
    return text.replace("<", "&lt;").replace(">", "&gt;")
```

The replacement happens before the text enters a `tool_result` block. It is the angle bracket escaping recommended for Claude Messages API applications with async tools, which send slow results later, and it reduces prompt injection risk only partly.